**Q: The end-to-end eval in the claude-cookbooks RAG example has prompt functions. I figured they call the Claude API themselves, same as the notebook does. Is that so?**

They don't. The end-to-end Promptfoo config in Anthropic's Retrieval Augmented Generation (RAG) cookbook has 3 prompts, each corresponding to a method. These prompt functions are identical to the ones in the `guide.ipynb` notebook with one exception: where the notebook versions call the Claude API, the evaluation versions just return the prompt. Promptfoo takes over from there, handling the orchestration of calling the API and storing the results. The config in question is `promptfooconfig_end_to_end.yaml`.